**Where the Worktree control appears in Claude Desktop**

The **Worktree** control, which gives a Claude Desktop Code tab session its own isolated Git worktree, sits in different places depending on the layout. The current layout puts it in the row under the prompt box. The earlier layout shows a **worktree** checkbox above the prompt box, beside the branch name. With a third-party provider and the prompt box not in the middle of the window, the row may show the project folder control without **Worktree**; in that case, click the project folder control and turn **Worktree** on there.